"Strategic Relevance" is a header line found only in the Corp Dev version of the tear sheet produced by the S&P Global tear-sheet skill. It is one sentence, synthesized from data, stating why the target is attractive to an acquirer. The skill asks for a neutral analytical perspective instead of the target's marketing language, and for a framing of what an acquirer gets rather than what the target is. Its good example reads: "Dominant position in commodity price benchmarks with regulatory moat and 70%+ gross margins — a capital-light, high-barrier data asset."